Hana, a technical writer, renamed a folder from `style-guide` to `style-guide-old`, and her team's in-house agent stopped offering its instructions. The developer, Marek, had coded a hard rejection for any mismatch between a folder and its declared name.

The folder is an Agent Skill, and the declared name is the `name` field in its `SKILL.md` frontmatter. The Agent Skills specification sets strict constraints on `name`: matching the parent directory, character set and maximum length. A client can use lenient validation, which deliberately relaxes these constraints to improve compatibility with skills authored for other clients.

Under lenient validation, a name that doesn't match the parent directory name produces a warning and the skill loads anyway. The same applies to a name that exceeds 64 characters. Marek turns both rejections into warnings. A missing description or completely unparseable YAML still causes a skip.